A contractor uses a development platform that embeds Claude Code and runs it on Amazon Bedrock. He has switched off pre-release capabilities, yet his auto mode requests still carry a `safeguards` field and an extra beta value.

The host platform's setting explains it. When a platform that embeds Claude Code sets `CLAUDE_CODE_PROVIDER_MANAGED_BY_HOST`, the variable `CLAUDE_CODE_DISABLE_EXPERIMENTAL_BETAS` doesn't stop auto mode sessions from asking the server for classifier review. That review adds an `anthropic-beta` value and a `safeguards` request field.

This holds for auto mode sessions on Amazon Bedrock, Google Cloud's Agent Platform (formerly Vertex AI), Microsoft Foundry, and a Claude apps gateway, which is Anthropic's self-hosted gateway. On such a host, he should expect both additions in his auto mode requests even with experimental betas disabled.